`list_events` is the Google Calendar tool behind the Commitments section of the business-pulse skill, part of Anthropic's Small Business plugin in the GitHub repository anthropics/knowledge-work-plugins. The skill uses it for two views. The first is filtered to the current week and surfaces key items: meetings with customers, deadlines and important holds. The second looks forward over the next 7 days and highlights anything that involves external parties.